`idle` with stop reason `requires_action`, appearing after the agent called a custom tool, has two possible explanations on a Claude Managed Agents (beta) self-hosted sandbox. Either the call needs your tool confirmation, or no worker or client serves that custom tool. The same state can mean something else at another moment: shortly after a worker claims a session, with no error event, it can indicate that the worker could not mount a memory store.